An online bookshop divides its monthly Claude API bill by its total number of jobs and gets an average that describes nothing real. The total mixes a live shopping assistant with a nightly run that writes catalog descriptions, and both use the same API key.

The `/claude-api cost-optimize` workflow treats these as separate traffic classes, meaning distinct workloads. An interactive path and a nightly job count as different classes even when they share a key. "Cost per task" means nothing when blended across classes, since one shopper conversation and one catalog description are different tasks.

The classes are noted while the scope is being established. From then on the cost profile, the ranking of cost levers and every validation run per class. The bookshop ends up with one baseline, one ranked plan and one set of checks for the assistant, and another for the catalog job.